**What exactly is the Notion plugin for Claude Code? Is it only an MCP server?**

It contains more than the server. The Notion plugin, listed in the Claude marketplace on claude.com, bundles two things into one Claude Code plugin: Notion Skills and the Notion MCP server. The listing sums it up as "Notion Skills + Notion MCP server packaged as a Claude Code plugin." Its purpose is to bring a team's Notion workspace directly into Claude Code, so the workspace can be searched and edited from there. The skills part consists of four specialized skills taken from the Notion Cookbook.